The Claude Academy course on giving Claude the right context is aimed at developers whose requests are growing toward the limit of Claude's context window, the token-limited space that holds documents, search results and conversation turns. Two examples of its audience are a developer whose app sends an increasing number of files and one whose agent's conversations keep lengthening.